Before handing keys to two colleagues building a recipe-scaling voice skill, a team lead wants to know whose rights each key will carry, since one colleague generated a short-lived key and the other received a long-lived one.

With Claude in Amazon Bedrock, these keys are bearer tokens (AWS's term is Amazon Bedrock API key), and each one carries the permissions of an IAM identity. A short-term token carries those of the IAM identity that generated it. A long-term token carries those of the IAM user it belongs to.

Whichever type it is, that identity needs both of these permissions:

```
bedrock-mantle:CallWithBearerToken
bedrock-mantle:CreateInference
```

The lead therefore checks two identities: the one that produced the short-term token and the IAM user behind the long-term token. Granting only one of the two permissions is not enough.